Finance asks the developer of an internal sales-coaching tool what adding safeguards will cost. He has heard the feature is free and is about to write zero in the budget line.

Only Anthropic's share is zero. Anthropic doesn't charge for Enterprise Frontier Safeguards (EFS), which is in beta on Claude Platform on AWS, but EFS uses a bucket in the company's own cloud account. The cloud provider bills for:

* storage
* reads and writes
* key operations
* any applicable network transfer

Network transfer deserves attention because Anthropic reads and writes the bucket from its own regions, which can affect that part of the bill. Anthropic recommends `us-east-1` for the Amazon S3 bucket. Separately, it recommends `us-east-2` as the workspace's **AWS region** to avoid network transfer costs. His budget should show these AWS items rather than an EFS fee.